**Fixing `Schema is too complex for compilation.`**

*Our agent has lots of tools, all with `strict: true`. The Claude API now returns that message. Where do we start?*

When a structured outputs request returns that error or hits the complexity limits, work through these in order:

1. Keep strict mode for critical tools, where a schema violation causes real problems. Rely on Claude's natural adherence for simpler ones.
2. Flatten nested structures where possible. Deep nesting combined with optional fields compounds complexity.
3. Consider spreading many strict tools across separate requests or subagents.

On Claude 5.5 and earlier models, reduce optional parameters as well. If a valid schema keeps failing, contact support and include your schema definition.